"What are the top issues affecting users this week?" is an ordinary question, and it is also a working way to query LogRocket data through Claude. Other samples are "Show me sessions with rage clicks on the signup form" and "Find sessions where users hit errors on the checkout page in the last 24 hours". These prompts come from the listing for the LogRocket plugin for Claude Code, which tells users to ask Claude naturally about their data.